Waiting more than 3 seconds between the steps of a multi-keystroke shortcut makes Claude Code cancel the sequence and show a short notice about the cancellation. The limit is counted from the preceding keystroke. Such a shortcut is pressed in order: for `ctrl+k ctrl+s`, the user presses Ctrl+K, lets go, and then presses Ctrl+S. Claude Code calls this kind of binding a chord, and the space character is what separates its keystrokes in the keybindings file.